**The `ssh_host` parameter**

`ssh_host` is the required parameter of a Claude Desktop SSH link, a `claude://code/new` link that opens the page for starting a Claude Code session on a remote host (Desktop v2.110.0 or later). Its value is either `host` or `user@host`, written the way you would write it in Desktop's **SSH host** field. When several people will open the same link, leave the username out so that each of them logs in under their own account.

```text
claude://code/new?ssh_host=build.example.com
```